The draft preferences summary in Claude for Outlook (Claude for M365) describes what was learned from a user's edits to drafts. The add-in places it in the Instructions field in Settings, on one line between two marker lines. While learning draft preferences is off, chat requests leave out a summary that is still in that form. If those lines have been edited, the add-in may not recognize the summary, and it then sends the summary with the rest of the Instructions field.